The OpusClip plugin for Claude handles the publishing end of short-video work as well as clipping. From chat, it can generate platform-ready social copy, and it can schedule or publish clips to the social accounts that the user has connected. OpusClip's Claude marketplace listing says that it "supports complete workflows, from raw upload to a published short."